Allocating and unallocating phone numbers share one operation in the Zoom Number Management API: a PATCH to `/number_management/allocation`, whose operation ID is `AllocateNumber`. Adding BYOC phone numbers is handled elsewhere, according to the endpoint inventory of the Zoom plugin in `anthropics/knowledge-work-plugins`. It uses this request, identified as `AddBYOCPhoneNumber`:

```
POST /number_management/byoc_numbers
```